A logistics company lets Claude look up shipment status on an internal server, and its security team signs the tunnel's server certificate from the company's own authority. An engineer filling in the operations calendar assumes something in the stack will refresh that certificate automatically.

Nothing will. For an MCP tunnel in Claude Enterprise that uses your own certificates, no job renews a server certificate that you issued, and requests fail once it expires. The engineer should record the expiry date and renew ahead of it: issue a new `tls.crt` and `tls.key` from the certificate authority (CA), check them, write them to each install, and confirm that the proxy loaded them.

The duty is different when the tunnel's setup component issues the server certificate. In that arrangement, the team's task is to check that renewal runs.